**How to fetch member preferences with the Claude Compliance API (curl)**

These steps retrieve the "Instructions for Claude" and Cowork "Global instructions" text of an Enterprise organization's current members from the beta `user_preferences` endpoint.

1. Put the organization's UUID in `ORG_UUID`; it fills the `org_uuid` path parameter. Put the Compliance API key in `ANTHROPIC_COMPLIANCE_API_KEY`.

2. Request the first page:

```bash
curl https://api.anthropic.com/v1/compliance/organizations/$ORG_UUID/user_preferences \
    -H 'anthropic-version: 2026-10-21' \
    -H "Authorization: Bearer $ANTHROPIC_COMPLIANCE_API_KEY"
```

The call sends the key as a bearer token. The headers defined for the endpoint are `anthropic-version` and `x-api-key`, the second of which is optional.

3. Choose a page size. Without a `limit` parameter the maximum is 20 results per page, and any value from 1 to 100 is accepted. Rows are sorted by when each member joined the organization, so the longest-standing members come first.

4. Copy `next_page` from the response into `NEXT_PAGE` and send it back as the `page` query parameter:

```bash
curl -G https://api.anthropic.com/v1/compliance/organizations/$ORG_UUID/user_preferences \
    --data-urlencode "limit=100" \
    --data-urlencode "page=$NEXT_PAGE" \
    -H 'anthropic-version: 2026-10-21' \
    -H "Authorization: Bearer $ANTHROPIC_COMPLIANCE_API_KEY"
```

Pass the token exactly as received. It is an opaque string whose format may change without notice, so do not parse it or read meaning into it.

5. Repeat step 4 until `next_page` is `null`. The server caps the work done for each request, which means a page with fewer rows than `limit`, or with no rows, can still be followed by more.